The Zoom Quality Management API is served from the base URL `https://api.zoom.us/v2`, according to the `quality-management.md` reference in the Zoom plugin of Anthropic's knowledge-work-plugins repository. That same reference names the canonical OpenAPI JSON for the API, which is published at https://developers.zoom.us/api-hub/quality-management/methods/endpoints.json on Zoom's developer site.